**Q: Is being a Claude Community Ambassador a fixed one-year term? And what happens if life gets busy and I can't keep it up?**

Anthropic describes membership in the Claude Community Ambassadors program as ongoing, with a condition attached: it continues as long as the Ambassador keeps hosting events and staying engaged. So it isn't framed as a one-year term. If circumstances change, whether that's a new job or simply less time, an Ambassador can step away from the program. Stepping away doesn't rule out coming back, because Anthropic lets former Ambassadors reapply when they're ready to take it up again.